A car-rental company is dropping its telematics vendor. Every script its agent runs reads a variable called `FLEET_API_KEY`, and the developer wants the old vendor's secret gone and a freshly configured entry under the same name, not a `FLEET_API_KEY_V2`.

Archiving does both jobs in a Claude Managed Agents vault, the store for agent credentials. It purges the credential's secret and frees its key, which is `secret_name` for an environment-variable credential or `mcp_server_url` for an MCP credential. Order matters: creating the replacement while the old one is active returns a 409. After archiving, he creates:

```json
{
  "display_name": "New telematics key",
  "auth": {
    "type": "environment_variable",
    "secret_name": "FLEET_API_KEY",
    "secret_value": "new-secret-here",
    "networking": {
      "type": "limited",
      "allowed_hosts": ["api.telematics.example"]
    }
  }
}
```

When nothing but the secret value changes, the existing credential can be updated in place instead.